The Anthropic SDK for Go can be used from a local source copy in another project by editing that project's `go.mod` with a replace directive, which points the module path at a local directory. CONTRIBUTING.md in the anthropic-sdk-go repository shows how to make the edit through the CLI, with `/path/to/anthropic-sdk-go` as a placeholder for the local copy:

```sh
$ go mod edit -replace github.com/anthropics/anthropic-sdk-go/v2=/path/to/anthropic-sdk-go
```